**`list_tools()` for aggregating tools, in MCP Python SDK style**

`client.list_tools()` is the call that fetches one server's tools in this pseudo-code, which follows Model Context Protocol (MCP) Python SDK patterns. The loop visits each MCP client of the application, awaits the response, and appends `tools_response.tools` to a shared list. After the loop, the full list is registered with the conversation. The `app` and `conversation` objects stand for the AI application's own code.

```python
# Pseudo-code using MCP Python SDK patterns
available_tools = []
for client in app.mcp_clients():
    tools_response = await client.list_tools()
    available_tools.extend(tools_response.tools)
conversation.register_available_tools(available_tools)
```